Most of Anil's week as a lease administrator goes to summarizing rental agreements, and now and then the finance team hands him a mortgage document as well. He is looking at a Claude connector and wants to know which of its tools concern those two kinds of paperwork.

The Claude marketplace listing for CREparser Deal Review names five lease and loan tools:

```
lease_save_template
lease_show_abstract
lease_validate_abstract
loan_show_abstract
loan_validate_abstract
```

An abstract is a summary of a document's key points, and the listing says the connector can abstract a loan's terms, reserves and deadlines. Leases and loans each have a show tool and a validate tool for the abstract. Leases have a third tool, `lease_save_template`, and no loan tool with a matching name appears on the listing.